A good-standing drop and a failed prefix check have different outcomes in the Claude API. In the first, the API discards a thinking block (reasoning from an earlier turn) because another account produced it and is no longer in good standing. On a covered model such as Claude Opus 5.5, that request succeeds. The prefix check, which models with preserved thinking run, fails a block when `system`, `tools`, or an earlier message has changed. That failure can produce a 400 error, depending on `prefix_mismatch_behavior`.